**Why the OS login name still appears in telemetry with end-user attribution off**

Turning off `endUserAttribution` in Claude Desktop on 3P does not remove every user-related attribute from OpenTelemetry data. The OS login name always goes out as `process.owner`, and the way to change it is to supply a static value. Likewise, a fixed `enduser.id` keeps being sent whether attribution is on or off, and it takes precedence over the signed-in identity. Both static values, `process.owner` and `enduser.id`, are set in `otlpResourceAttributes`.